**I assumed plan-payroll always forecasts a full quarter ahead. Is that right, and can I change the pay date?**

No, the default is shorter. The plan-payroll skill in Anthropic's Small Business plugin takes a `--horizon` argument, the forecast window in days, which accepts 30, 60 or 90 and defaults to `30`. To look a quarter ahead, you would set `--horizon` to `90`. The pay date is adjustable through the optional `--payroll-date` argument, which names the date payroll runs. If you leave it out, the skill uses the next scheduled pay date. Those two are the arguments the skill accepts.